The install/callback flow of a Rivet-based Zoom integration uses a redirect URI, a setting that applies only when the app relies on User OAuth. In the Zoom App Marketplace the address sits under OAuth settings, in the Redirect URL field. The Zoom plugin for Claude, in its Rivet SDK reference, standardizes the environment variable for this address as `RIVET_REDIRECT_URI`, and its sample value uses `YOUR_DEV_HOST` as a stand-in for the host:

```env
RIVET_REDIRECT_URI="http://YOUR_DEV_HOST:4002"
```